Mireille, a freelance web developer, has finished a small fix for the Anthropic SDK for TypeScript and opened a draft pull request. The diff lists a dozen files she never touched, and she isn't sure she aimed it at the right branch.

The `CLAUDE.md` contributor guide in anthropics/anthropic-sdk-typescript covers both doubts. Pull requests target the repository's default branch. In the public repository that branch is `main`. Anywhere else the name shouldn't be assumed, and this command shows it:

```sh
gh repo view --json defaultBranchRef
```

The stray files most likely come from an out-of-date base, since the guide notes that a stale base shows up as unrelated changed files. It asks contributors to rebase onto the current base before requesting review, so Mireille rebases her branch first and only then asks a reviewer to look.